**`claude_organization_settings_updated`**

`claude_organization_settings_updated` (object `ClaudeOrganizationSettingsUpdated`) is an activity type in Anthropic's Compliance API, listed by `GET /v1/compliance/activities`. It records that organization settings were updated. Its `updates` array holds typed entries that describe the changed settings, drawn from 190 possible kinds. Examples are `name` for the organization name, `capabilities` for organization capabilities, and `redact_content` for the organization's content-redaction setting.